**Q: What does startup code for the Zoom Meeting SDK on Linux look like, and how do I tell that it worked?**

Include `zoom_sdk.h`, add `USING_ZOOM_SDK_NAMESPACE`, fill an `InitParam` struct and pass it to `InitSDK`. The call returns an `SDKError`, which you compare with `SDKERR_SUCCESS`. The example in the Linux guide of the Zoom plugin for Claude sets both URL fields to "https://zoom.us", chooses English, and sets `enableLogByDefault` and `enableGenerateDump` to true:

```cpp
#include "zoom_sdk.h"

USING_ZOOM_SDK_NAMESPACE

void InitMeetingSDK() {
    SDKError err(SDKERR_SUCCESS);
    InitParam initParam;

    initParam.strWebDomain = "https://zoom.us";
    initParam.strSupportUrl = "https://zoom.us";
    initParam.emLanguageID = LANGUAGE_English;
    initParam.enableLogByDefault = true;
    initParam.enableGenerateDump = true;

    err = InitSDK(initParam);
    if (err != SDKERR_SUCCESS) {
        std::cerr << "Init meetingSdk:error" << std::endl;
    }
}
```